**Q: My first run of the Agent SDK workshop demo didn't look anything up. Is my setup broken?**

That is what the first run is supposed to do. The guided demo (`01-guided-demo`) in Anthropic's `anthropics/agent-sdk-workshop` repository begins at Stage 0, the baseline, where all three switches in `config.py` are off: `ENABLE_TOOLS`, `ENABLE_SUBAGENTS` and `ENABLE_MEMORY`. In that state the Python agent is just chat with a system prompt, so it has no lookups, no delegation to specialists and no memory between runs. Read its attempt at the company briefing, because it is your point of comparison for the three later runs. Then turn on `ENABLE_TOOLS` for Stage 1 and run `./workshop demo` again from the repository root.